When the school year ends, a teacher named Greta wants confetti flying outward in the staff Slack. Anthropic's slack-gif-creator skill, a toolkit Claude can load for Slack GIFs, calls this an explode or particle burst: many small particles radiating outward.

The method starts by generating particles with random angles and velocities. On each update, every particle moves by its velocity, where `vx` is horizontal and `vy` is vertical, and gravity is added to the vertical velocity:

```python
x += vx
y += vy
vy += gravity_constant
```

Because `vy` keeps changing by the gravity constant, the confetti is pulled down after it scatters. The last step is to fade the particles out over time by reducing alpha, the transparency value, so Greta's confetti disappears gradually.